Testing programmatic tool calling (tool calls made from Claude's own code in a container) across all four Mythos models requires a platform that lists Claude Mythos Preview alongside Claude Mythos 5, Claude Mythos 5.1, and Claude Mythos 5.2. Claude Platform on AWS lists none of them. Claude Models on Google Cloud (Anthropic managed) and Microsoft Foundry (hosted on Anthropic) list three. The full set, within a 19-model list that is the longest of the four, is on the Claude API.